Why does one reopened working copy match the default branch while another still shows old commits? Mei, who maintains a charting library, sees both after running `claude --worktree` with existing names.

Claude Code reopens an existing worktree (a separate checkout with its own branch) at its old tip or resets it to the default branch. The reset needs `worktree.baseRef` at its default, `"fresh"`, plus all of these:

* The sandbox isn't restricting file writes in the session, and neither the worktree's nor the main checkout's `.claude` settings files enable it.
* Git reports no uncommitted changes or untracked files; gitignored files don't count.
* The worktree is still on the branch Claude Code created.
* It has no commits of its own, or its remote branch is deleted and its non-merge commits are already on the default branch.

Other cases also skip the reset, such as unverifiable state or pull or merge request names.